# Worked Example: Removing a Skill Version on Google Cloud (Anthropic Managed)

A developer who reaches Claude through Google Cloud (Anthropic managed) wants to delete one version of a skill and then record which version was deleted. The Delete Skill Version endpoint handles the first part, and its response supplies the second.

**Building the URL.** On this platform the address carries more than the skill and the version. It also names the Google Cloud project and the workspace, with `locations/global` between them and `invoke` ahead of the `/v1/skills/...` path. The developer sets `ANTHROPIC_GOOGLE_CLOUD_PROJECT`, `ANTHROPIC_GOOGLE_CLOUD_WORKSPACE_ID`, `SKILL_ID` and `VERSION`.

**Authenticating.** The bearer token is an access token that gcloud prints, inserted directly into the `Authorization` header:

```bash
curl https://claude.googleapis.com/v1/projects/$ANTHROPIC_GOOGLE_CLOUD_PROJECT/locations/global/workspaces/$ANTHROPIC_GOOGLE_CLOUD_WORKSPACE_ID/invoke/v1/skills/$SKILL_ID/versions/$VERSION \
    -X DELETE \
    -H 'anthropic-version: 2026-10-21' \
    -H "Authorization: Bearer $(gcloud auth application-default print-access-token)"
```

**Confirming the result.** Success returns a `DeletedSkillVersion` object. The developer first tests its `type` field against the string `"skill_version_deleted"`, which is the only value that field takes for Skill Versions.

**Recording the ID.** Two fields in the object hold the identifier of the deleted version, `skill_version_id` and `id`, and their values are always identical. The developer stores `skill_version_id`, because `id` is deprecated and `skill_version_id` is its replacement.